Halfway through a long reconciliation of donor pledges in Slack, Claude is still calling a charity's fundraising service, and the scheduled key swap is due. The developer has been delaying such swaps until midnight, assuming that running work would keep holding the old key.

The delay isn't needed for that reason. The key is a credential on a Claude Tag Bundle, and when the Claude Tag API updates its secret, Claude Tag begins using the new one within about a minute, including in work that's already in progress. The API is in beta and available to Claude Enterprise organizations only. What needs care is the old key: leave it valid at the fundraising service for a few minutes after the update, and revoke it only then. Before sending the update, read the credential and check its hosts and settings.